**Three families of `reason` in a file frame**

An AI security server for Inference hooks (Claude Enterprise only) receives a file frame when a member uploads a file that a file check covers. File checks are in beta. A `reason` field turns up in three situations, and each has its own vocabulary.

*The cause lies in the file.* `sensitivity_labels.type` is `unreadable` when the file can hold a Microsoft Purview sensitivity label but Anthropic couldn't read one. `encrypted` marks an encrypted or rights-protected file, though some such files report differently. `damaged` marks a damaged file. `legacy_binary` marks an older binary Office format with no readable label, while an old file with a readable label gives `found`. `too_large` says that the label data, or the structure holding it, takes more than the read allows. The organization's file size limit plays no part in it.

*The labels went unread, or the read didn't finish.* Here the type is `not_checked`. `time_limit` follows Anthropic's 1-second wait for labels. `failed` covers a read that failed, was skipped, or gave an answer Anthropic couldn't rely on. `not_supported` means that the upload route doesn't read labels.

*The file's bytes are absent.* `content.type` is `not_sent`, with `not_enabled` when the organization hasn't turned content on and `not_supported` when the upload route doesn't send content. The server then decides from the rest of the frame by its own policy.

All three families use `null` when no named reason fits. The label types `found` and `not_applicable` have no `reason` field at all. The second is for kinds of files that Anthropic doesn't read labels from, such as images and text files.

`not_supported` appears in two families, so code has to track which object it came from. The objects are independent: `sensitivity_labels` doesn't depend on whether `content` holds the file.